Every Monday, a script at a beekeeping-supply shop sends a tiny test prompt to each Claude model that its product-description generator uses, just to see whether the model still answers. The developer built it out of worry that a model might disappear.

The worry has a basis: Anthropic regularly retires older Claude models as safer and more capable ones launch. A test prompt can only show that a model is gone, though, and it can't say what to switch to. Anthropic's model deprecations page covers both questions, because it shows all API deprecations along with recommended replacements:

https://platform.claude.com/docs/en/about-claude/model-deprecations

The developer can compare the model IDs in the generator's configuration with the deprecations shown on that page. Where an ID matches, the recommended replacement is the model to try on a sample of the shop's product descriptions.